Transcript excerpts, a risk type such as **Followed a prompt injection**, and in most cases a suggested fix: together these describe one risky act in a session of self-hosted Claude Managed Agents. Risk detection, the feature that reviews agent sessions, calls this unit a finding. Where a fix is recommended, a link leads to the page on which you apply it. Don't expect a recommendation every time, because not every finding includes one.